**Q: I can see Cowork in the message box, but clicking it brings up an upgrade prompt. Bug?**

It isn't a bug. If selecting **Cowork** in Claude's message box asks you to upgrade, your plan doesn't include Cowork. This applies to accounts with the legacy setup, where **Chat** and **Cowork** appear as separate options. An upgrade prompt is a different symptom from the options being hidden altogether. Hidden options point to causes such as incognito being on, Chat and Cowork being combined for your account, your organization turning off Cowork, or **Cowork in the cloud** being off for you on a Team or Enterprise plan.